A freelance video editor has a client who records hour-long interviews and wants short pieces of them for social media. While reading Anthropic's customer stories, she comes across a company she half recognizes and wonders whether it works in this area and how large its audience is. The company is OpusClip, an AI video clipping platform that turns long-form content into short-form social video. According to Anthropic's case study, more than 16 million creators and media companies use it. The case study lists OpusClip as a software startup located in North America. The story itself, titled "OpusClip builds its GTM engine with Claude Code," concerns the company's revenue team, with GTM standing for go-to-market, rather than the clipping product she would use.